**Q: I thought an untouched worktree gets cleaned up silently. Mine has submodules, I edited nothing, and Claude Code still prompted me on exit. What's going on?**

Automatic removal depends on Claude Code confirming the worktree is clean. On exit from an interactive session in a worktree Claude created with git, it checks for changed or untracked files, uncommitted work inside checked-out submodules, and new commits.

If it can't verify that state, because it can't count the worktree's changes or can't inspect the submodule checkouts, Claude Code prompts you instead of removing the worktree automatically. The prompt names what it couldn't check, so read it to see whether this is your case. Claude also asks about a clean worktree if you named the session, or resumed it in an existing worktree on v2.1.359 or later.